# A conversation about reminders and prompt injection on Claude Sonnet 5.5

Two engineers discuss their Claude API agent and its harness, the code that runs the tool loop.

**Priya:** I want the harness to remind Claude Sonnet 5.5 to post an update when a turn goes quiet. Does that work?

**Tom:** At `high` effort, with a tool for messaging the user, it does. Updates become more frequent, the longest silences shrink, and task quality doesn't measurably move.

**Priya:** My worry is injection resistance. The reminder lands right after tool results.

**Tom:** That's a fair concern. The model is trained to resist indirect prompt injection, meaning hostile instructions hidden in tool results or other material it reads. Sometimes it flags legitimate text. A real user message placed inside a `tool_result` block, or sent as a mid-conversation system message directly after a tool result, can be reported as text posing as the user. The model may then ignore it or ask the user to confirm.

**Priya:** So is my reminder as risky as a countdown?

**Tom:** The frequency is different. A token countdown after every tool result, or instructions and context added on every step, can put text there on each tool call. Users messaging mid-turn is another cause. An occasional one-turn reminder shows up far less often. If it still provokes that reaction, send it less often.

**Priya:** Suppose a reminder is due just as the user types something. Can I join them into one string?

**Tom:** No. A notice and the user's words never share a block. The user's words come first, and the reminder follows in a separate mid-conversation system message.